Aiko has just inherited admin duties for her game studio's Claude Console organization. The studio also has a Claude Team plan with company login, and nobody remembers whether the Console side was ever connected to it.

There is a quick test for a company that has both a Console organization and a Team or Enterprise plan: try to open platform.claude.com/settings/identity. If Aiko can access it, the Console organization is already linked to the parent organization (the entity that stores shared single sign-on, or SSO, settings) and SSO is already configured. If she can't, an Owner on the Team or Enterprise plan can initiate a merge, which links the Console organization to their parent organization and the existing SSO configuration. That Owner starts from claude.ai, because Console organizations can't initiate a merge.